`./scripts/tripwires` in anthropic-sdk-rust runs the tripwire tests that a change of the API can set off. A tripwire is a test that checks a list of generated members and fails in place of the library's build. These tests are marked `#[ignore]`, and their name or module contains `tripwire`. CI runs the script on `synced/published` only, so the repository's CLAUDE.md tells contributors to run it themselves when they change a list:

```sh
./scripts/tripwires
```